**Click accuracy is bad across the board**

When a Claude computer use agent is inaccurate all the time, suspect that the display resolution is too low. This differs from a steady offset in one direction, which points to missing coordinate scaling, and from clicks on the wrong element, which point to ambiguous instructions or look-alike elements. For generally poor accuracy with the computer use tool on the Claude API, the suggested starting point is a resolution of 1280x720.